# How to Lay Out a Spreadsheet of Claude Token Rates

These steps produce a rate sheet that mirrors the way Anthropic prices Claude models.

1. **Fix the unit.** Record everything in USD per MTok. An MTok is a million tokens, so $5 / MTok is $5 for each million.

2. **Create five rate columns.** Use base input, 5-minute cache writes, 1-hour cache writes, cache hits and refreshes, and output. The write columns price storing a prompt prefix in each prompt cache. A separate refresh column is unnecessary, because a read refreshes the prefix and is billed at the same rate.

3. **Give Claude Haiku 5.5 two rows.** No other listed model needs this, since only its rates depend on prompt size.

   | Prompt size | Input | 5-minute write | 1-hour write | Hit/refresh | Output |
   | :-- | :-- | :-- | :-- | :-- | :-- |
   | Up to 100,000 tokens | $0.10 | $0.125 | $0.20 | $0.01 | $0.50 |
   | Over 100,000 tokens | $0.50 | $0.625 | $1 | $0.05 | $2.50 |

   Each value in the second row is five times the one above it.

4. **Give Claude Sonnet 5 one row with no end date.** Enter $2 input and $10 output. Those figures were first announced as introductory pricing through August 31, 2026, and they are now the standard price. Delete any row holding $3/$15 from September 1, 2026, because that increase will not occur.

5. **Add an availability column.** Mark Claude Mythos 5.2, Claude Mythos 5.1 and Claude Mythos 5 as limited availability. Only organizations verified through Anthropic's verification programs, the Cyber Verification Program being one, can use limited-access models. Note in the cell that access is requested by applying to the program covering the use case.